**Unified Claude: One Starting Point for Chat and Cowork**

Unified Claude is Anthropic's name for a single experience that covers both chat and Cowork in Claude Enterprise organizations. It first ran as a public beta, and Anthropic's Claude changelog later announced that it had become generally available for Claude Enterprise.

The change is easiest to see at the start of a task. When Unified Claude is on, a member of the organization does not choose between chat and Cowork before beginning, because every conversation opens the same way, as a chat.

What happens next depends on the work. If the task needs code or files, Claude carries it on in a cloud sandbox. That sandbox is managed by Anthropic. The design therefore has two parts: a common entry point, which is always a chat, and a continuation in the Anthropic-managed cloud sandbox for tasks that call for code or files.

For a new Claude Enterprise organization, this behavior is the starting state, since new organizations have Unified Claude on by default. Members of such an organization begin their conversations as chats without anyone having to switch the feature on first.